**I've shipped plenty of API integrations but never touched Zoom recordings. Which questions tend to come up there?**

According to the rest-api skill of the partner-built Zoom plugin in Anthropic's knowledge-work-plugins repository, forum questions about Zoom recordings and transcripts commonly fall into three groups. One is downloading recordings, where the issues are authentication for the `download_url` and redirects. Another is bulk download across an account or across users. The last is getting transcripts, along with transcription availability. The skill lists these under "Recordings + Transcripts" in its checklist of the most common forum questions for Zoom REST API integrations.